Halfway down the markdown review file for a Claude coding tutor's test cases, the layout falls apart. Case 12 ends early and the rest of the student's question spills out of its block. That student had pasted a code snippet wrapped in three backticks.

The developer had wrapped every case in a three-backtick fence, the line of backticks that opens and closes a literal block. A matching line inside the case closed the block. The `/claude-api build-eval` workflow's rule for showing eval inputs in markdown is that the fence must be longer than any run of backticks in that case's text. For a case containing three in a row, four are enough:

`````markdown
````
Why does this fail?
```
print(total
```
````
`````

A case containing a run of four backticks needs a fence of at least five.